**Why only 20 colleagues appear**

Hundreds of people at Lena's logistics firm have customized Claude, yet her first request for their saved instructions brought back 20 rows, all belonging to long-serving staff.

Both symptoms follow from how the Claude Compliance API's `GET /v1/compliance/organizations/{org_uuid}/user_preferences` endpoint (beta, Enterprise organizations only) orders and splits its results. Members are listed in the order they joined the organization, oldest first. The `limit` query parameter caps the rows per page: it defaults to 20, with a minimum of 1 and a maximum of 100. The `page` query parameter retrieves later pages, using the `next_page` token from the previous response.

Lena raises the cap to the maximum:

```bash
curl "https://api.anthropic.com/v1/compliance/organizations/$ORG_UUID/user_preferences?limit=100" \
    -H 'anthropic-version: 2026-10-21' \
    -H "Authorization: Bearer $ANTHROPIC_COMPLIANCE_API_KEY"
```

People who joined more recently appear on later pages, which she reaches by passing each token as `page`.